A Python or TypeScript developer who already has a browser or desktop for Claude to operate still has to link it to the browser use tool (webpage navigation, reading and interaction) or the computer use tool (screenshot, mouse and keyboard control). The Anthropic SDKs for those two languages include classes that make this link, while the browser or desktop itself comes from the developer. These classes are the browser and computer use SDK toolsets.